**Researcher subagent in the Multi-Agent Research System demo**

A Researcher is one of the subagents, or delegated helper agents, in the Multi-Agent Research System, the Python `research-agent` demo in `anthropics/claude-agent-sdk-demos`. Each Researcher has two tools, `WebSearch` and `Write`. Its purpose is to gather information from the web. When it has findings, it saves them as Markdown files in the `files/research_notes/` directory.